Hand-edited YAML tends to collect misspelled settings, and a developer at a wedding-planning marketplace worries about typing `shutdown_timout` in the file that controls the gateway between Claude Enterprise and the vendor-directory MCP server. One line in the reference MCP tunnel config for Docker Compose bears on this.

With `local_tunnel_client: true` set in `config/mcp-proxy.yaml`, the proxy (the `mcp-proxy` container of the tunnel stack) refuses unknown keys in that file. A misspelled key or an invented one, such as a custom `owner:` note, is refused.

```yaml
listen_addr: ":8080"
log_level: info
shutdown_timeout: 30s
# The proxy then refuses unknown keys in this file.
local_tunnel_client: true
```

The edits that the reference proxy config asks for are your own `routes` and a narrower `upstream.allowed_ips`, so the developer leaves this line in place and keeps any notes as YAML comments.